**I always phrase my requests to Claude as questions because I assumed that works best. Is that right?**

No, instructions are the better form for a prompt to Claude. This is the principle of being "direct," which concerns how you structure the request. It has two parts: use instructions rather than questions, and start with a direct action verb such as "Write," "Create," or "Generate."

For example, the question "What should this person eat?" becomes the instruction "Generate a one-day meal plan for an athlete that meets their dietary restrictions." The verb at the front tells Claude which action to take, and the rest of the sentence defines the thing to produce.